**Can I drop inputs in a scratch folder after the sandbox is up?**

*Our launch script for Claude Managed Agents self-hosted sandboxes starts the container first, then copies the session's files into some temp folder whenever the download finishes. Anything wrong with that?*

Two things need changing: the place and the order. Session-specific files for a self-hosted sandbox in Claude Managed Agents (beta) belong in the working directory, and they should be there before the session's first tool runs. An SDK worker inside the sandbox sets that directory with `workdir`, as in this Python line:

```python
worker = EnvironmentWorker(client, workdir="/workspace")
```

Reorder your spawn script or `--on-work` handler so that it retrieves the session, reads the file references from `metadata`, and finishes staging ahead of any tool call. Anthropic doesn't mount the files for you, so this step is your script's job.